The Claude apps gateway does not send inference traffic or usage data to Anthropic unless it is configured to use the Claude API. The condition matters because the gateway, a self-hosted control plane for Claude Code, can route inference to three providers: the Claude API, Amazon Bedrock, or Google Cloud. Anthropic stated this behavior when it introduced the gateway on June 29, 2026.